The ElevenLabs plugin for Claude lists a group of tools for creating and managing ElevenAgents, the voice and chat agents in an ElevenLabs workspace. Its Claude marketplace listing includes these names:

```
agents_create
agents_delete
agents_create_branch
agents_create_draft
agents_delete_draft
agents_create_deployment
agents_create_test
agents_create_tool
```

Agents and drafts each appear here with both a create tool and a delete tool, alongside create tools for branches, deployments, tests and tools.